A publisher's manuscript-review agent is due to move to Claude Fable 5.2. Its developer has been experimenting with an early-stage Claude Platform feature and holds the migration ticket open over one doubt: will the new model be accepted there, or must the experiment stay on an older one?

The feature is Dreams, a research preview. Dreams gained Claude Fable 5.2 (`claude-fable-5-2`) as a supported model on November 9, 2026, the same day the model launched, so there was no waiting period. That announcement named Claude Fable 5.2 only, although Claude Mythos 5.2 launched alongside it. The developer can close the ticket while noting two conditions: Dreams was still a research preview, and Claude Fable 5.2 required 30-day data retention unless Anthropic expressly authorized zero data retention.